**Do I need a follow-up request to find out a new Managed Agents session's status in Go, or is it in the create response?**

It is already there. A successful `client.Beta.Sessions.New` call in Anthropic's Go SDK returns the Claude Managed Agents session, and its `ID` and `Status` fields can be read straight away. The one thing to do first is check the returned `err`:

```go
session, err := client.Beta.Sessions.New(ctx, params) // params is an anthropic.BetaSessionNewParams
if err != nil {
    panic(err)
}
fmt.Printf("Session ID: %s, status: %s\n", session.ID, session.Status)
```

Both fields print with the `%s` verb. Hold on to `session.ID`, because later calls such as `client.Beta.Sessions.Events.Send`, which sends a user message to the session, take it as an argument.